Priya, a freelance web developer, has built a button on a yoga studio's site that should send instructors to Zoom to approve access. The button has no destination yet, and she needs the exact address.

In Zoom's OAuth 2.0 flow, used by apps acting on behalf of users, that destination is the authorization URL. The authentication reference in the Zoom plugin for Claude, a partner-built plugin in Anthropic's knowledge-work-plugins repository, gives it as:

```
https://zoom.us/oauth/authorize?response_type=code&client_id={clientId}&redirect_uri={redirectUri}
```

It carries three query parameters. `response_type` is set to `code`, while `{clientId}` and `{redirectUri}` are placeholders that Priya replaces with her app's values. Redirecting here is the second step of the flow: the instructor grants permission, and Zoom then redirects back with an auth code that the app exchanges for an access token.